Which models fall under a given Anthropic rate-limit entry depends on the organization, since only the models it has access to are listed. Two organizations can therefore see different lists. Aliases appear alongside the other model names. For any entry whose `group.type` is something other than `"model_group"`, there is no list and the value is `null`. The public beta Anthropic Terraform provider returns this information as `models` on each item of the `anthropic_rate_limits` data source.

```hcl
data "anthropic_rate_limits" "org" {}

output "models_per_entry" {
  value = data.anthropic_rate_limits.org.items[*].models
}
```